**Getting more than 20 Claude Academy enrollments at once**

Twenty enrollments per page, sorted by `created_at` in descending order, is what the Admin API sends when a request names no parameters, all of which are optional. An export can raise the page size as high as 1,000 or lower it to 1. It can also sort by last change or reverse the direction to ascending. The size comes from `limit`, the sort field from `order_by`, and the direction from `order`:

```
GET /v1/organizations/academy/enrollments?limit=1000&order_by=updated_at&order=desc
```